**Q: Our support staff chat with Claude at claude.ai and want it to reach our private ticketing MCP server. Should I follow the Claude Platform tunnel setup?**

Not for that use. An MCP tunnel on Claude Platform (a research preview) connects a workspace to private Model Context Protocol (MCP) servers for Claude Managed Agents or the Messages API. Reaching private MCP servers from claude.ai takes a separate MCP tunnel, set up in Claude Enterprise. The Claude Enterprise tunnel has network requirements and a security model of its own, so don't assume the firewall rules or security layers of the Claude Platform tunnel carry over. If you want both claude.ai and API access to the ticketing server, plan for both tunnels.